**`mount_path`, `url` and `checkout` in a repository resource**

`mount_path`, `url` and `checkout` are three fields of the GitHub repository resource in the example response of Get Session Resource, a Managed Agents beta endpoint of the Claude API. Their example values are:

```json
"mount_path": "/workspace/example-repo",
"url": "https://github.com/example-org/example-repo",
"checkout": {
  "name": "main",
  "type": "branch"
}
```

The first two are strings in this example, while `checkout` is an object with its own `name` and `type` keys.